**Q: Packages in a Claude Managed Agents environment are cached between sessions, right? And which installers can I use?**

Yes, they are cached across sessions, a session being one run of an agent in that environment. The supported package managers are `apt`, `cargo`, `gem`, `go`, `npm` and `pip`, listed in the environment's config like this:

```json
"packages": {"pip": ["pandas"], "npm": []}
```

Two other rules apply when you manage environments. A name must be unique within its workspace, so two environments in the same workspace cannot share one. Deletion works only if no sessions reference the environment. Listing, retrieving, archiving and deleting use the standard HTTP verbs on `/v1/environments[/:id][/archive]`.